Serving outside customers falls beyond what a company gains by applying to Anthropic from a software vendor's link. That approval, for Claude requests sent through the vendor, is limited to internal use, and the applicant confirms as much while filling in the application. A company that wants its own customers to benefit needs Anthropic's approval to offer the program to them. Without it, Enterprise Frontier Safeguards (EFS), still a beta, remains internal-use only.